Yusuf is about to open a pull request against an official Model Context Protocol (MCP) extension repository, and his manager asks what rights he would be handing over.

SEP-2133, the MCP extensions proposal created 2025-01-21, lists them. By submitting, Yusuf represents that he has legal authority to grant the rights and that the work is original or he has sufficient rights to submit it. He grants the Linux Foundation and recipients of the specification a perpetual, worldwide, non-exclusive, no-charge, royalty-free, irrevocable license. It covers reproducing, preparing derivative works of, publicly displaying, publicly performing, sublicensing and distributing the contribution. It also covers the rights to make, have made, use, offer to sell, sell, import and otherwise transfer implementations.

No other patent, trademark, copyright or intellectual property rights are granted, including by implication, waiver or estoppel. SEP-2133 is a historical record of the accepted design.